**Claude Compliance API in linked Claude Enterprise organizations**

The Claude Compliance API, which lets security and compliance platforms monitor Claude activity, is enabled at the parent level when a Claude Enterprise organization is linked to a parent organization. The Primary Owner of the parent organization turns it on. That setting then applies to every organization linked to the parent.